**How should code in the Anthropic Ruby SDK decide whether a given model supports a feature?**

Not by looking at the model ID. The CLAUDE.md file in anthropics/anthropic-sdk-ruby warns against inferring capabilities from model names for two reasons: lists of names go stale on the next launch, and they rarely cover the spellings used on Bedrock and Vertex. Its advice is to use an explicit option or simply send the request. Two existing lookups are accepted precedents: the exact-match tables mirrored from the other SDKs, `Client::MODEL_NONSTREAMING_TOKENS` and `Resources::Messages::MODELS_TO_WARN_WITH_THINKING_ENABLED`.